# Decision guide: which connection check fits your Claude Enterprise MCP tunnel deployment?

After an MCP tunnel stack in Claude Enterprise is set up with an HTTP forward proxy, its connection is checked through the log of the tunnel client, the component that connects to Anthropic. The command and the pass criteria depend on how the stack was deployed.

**If the stack runs on Docker Compose,** one command does the job. Run it from the deployment directory:

```bash
docker compose logs tunnel-client | grep -E "relay authenticated|at capacity"
```

**If the stack runs on Helm,** two commands are needed, one for pod status and one for logs. Use your own install name if it isn't `mcp-tunnel`:

```bash
kubectl -n mcp-tunnel get pods -l app.kubernetes.io/component=gateway
kubectl -n mcp-tunnel logs -l app.kubernetes.io/component=gateway -c tunnel-client --prefix --tail=-1 |
  grep -E "relay authenticated|at capacity"
```

| Criterion | Docker Compose | Helm |
| --- | --- | --- |
| `relay authenticated` lines list your route names | Required | Required |
| `at capacity` line | Must not appear | Must not appear |
| `2/2` under `READY` on each gateway pod | Not part of the check | Required |

Both deployments rely on the same signal: `relay authenticated` appears when Anthropic has accepted the connect token, which is the tunnel client's credential.

**If your question is whether traffic uses the forward proxy,** neither log search answers it, since a directly connected client passes as well. The tunnel client's `doctor` command shows how the client connects.

Whichever deployment you have, a tool call through the tunnel follows the log check and completes the verification.